Claude for Apple Watch does not stay signed out after its session is terminated from Claude's Active sessions list under Settings > Account. Terminated devices normally have to log in again to access the account (Claude Code excepted), but an Apple Watch signs in again by itself when it is near the user's iPhone.